**Where do I answer a thread's question in a Cowork project?**

*One of my project's threads asked me something in its reply. Must I open that thread to respond?*

You don't need to. If your organization deploys Claude Desktop with its own model provider and has turned on the project coordinator, you can type your answer in the project's chat, and Claude passes it on to the thread that asked.

You may not get a written reply in the chat. When Claude has nothing to add, a line below your answer shows which thread is at work on it. That line tells you where your answer went.